**Test setup** is the step that divides the first two Claude Console statuses of a customer-owned bucket, Amazon S3 or Google Cloud Storage, in Enterprise Frontier Safeguards (beta). A bucket that hasn't passed it shows **Needs setup**. One that has passed it and isn't used by any workspace shows **Ready**. Once a workspace is set to use the bucket, the status is **Active**.